Medical event models, as Epic's Seth Hain described them, are AI models trained specifically on real-world health records rather than general web text. Hain, who is SVP of R&D at the healthcare technology company, said Epic was building such models internally. He mentioned them at Anthropic's "The Briefing: Enterprise Agents" after discussing the immediate opportunities he saw for agentic AI in healthcare.